An integration developer at a logistics firm is puzzled. The same bearer token that reads data from Zoom Phone endpoints gets a 401 "invalid token" response from every Zoom Contact Center endpoint. Since the token works for Phone, he assumes it must be fine. The Contact Center reference in the Zoom plugin, a partner-built Claude plugin, lists this exact case among common forum asks and points to two checks. He should confirm that the Contact Center scopes are present on the active token itself, not only in the app configuration. He should also confirm that the requester has Contact Center admin permissions in the target account. Success against Phone endpoints settles neither question, so he inspects the scopes on the token in use and then looks up the requester's role in the account being called.